# Handoff letter: the Java catalog collector on Claude Sonnet 4.6

You are taking over a job that uses Claude's computer use tool, through the Java SDK, to read product listings from a desktop catalog application. Here is why it looks the way it does.

We run `computer_20251124` because Claude Sonnet 4.6 supports computer use only through that version. It is in beta and needs `computer-use-2025-11-24`. In Java the header goes through `.addBeta()` on the beta namespace. If you port the job, the equivalent is `Betas` in C# and Go, `.add_beta()` in Rust, and `betas` otherwise. The bash tool in our requests is not the reason for the header; neither bash nor the text editor tool requires it.

A model swap that keeps this tool version has these other options: Claude Fable 5.1, Claude Mythos 5.1, Claude Fable 5, Claude Mythos 5, Claude Opus 5, Claude Sonnet 5, Claude Opus 4.8, Claude Opus 4.7, Claude Opus 4.6, and Claude Opus 4.5. Note that Claude Opus 4.5 is deprecated on Anthropic-operated platforms.

The job runs in the background, in a trusted environment, on purpose. Computer use might be slower than a person at the keyboard, so it suits work such as information gathering or automated software testing, where nobody is waiting on each click.

Our prompt is detailed because the catalog is a niche application. Claude Sonnet 4.6, like any model doing computer use, might choose tools wrongly, hallucinate a choice, or act unexpectedly, and reliability might fall with niche software or several applications at once.

One quirk remains. The scroll action accepts up, down, left, or right plus an amount, but the catalog's list pane ignores it, so our prompt names Page Down as the fallback.